# Pre-deployment checklist: a TypeScript service on Claude in Amazon Bedrock

Work through these checks before releasing a TypeScript service that calls Claude through the Messages API on Amazon Bedrock's `bedrock-mantle` endpoint.

```typescript
import { AnthropicBedrockMantle } from "@anthropic-ai/bedrock-sdk";

const client = new AnthropicBedrockMantle({ awsRegion: "us-east-1" });

const message = await client.messages.create({
  model: "anthropic.claude-opus-5-5",
  max_tokens: 1024,
  messages: [{ role: "user", content: "Hello, Claude" }]
});

const textBlock = message.content.find((block) => block.type === "text");
if (textBlock) {
  console.log(textBlock.text);
}
```

- [ ] **The package is installed.** `AnthropicBedrockMantle` comes from `npm install @anthropic-ai/bedrock-sdk`.
- [ ] **The region has a known origin.** The code above passes `awsRegion` at creation. Setting `AWS_REGION` is the other option. With neither, the TypeScript SDK tries `AWS_DEFAULT_REGION`, a fallback shared by all SDKs but Java.
- [ ] **The intended credential is the one in use.** Credentials passed at client creation come first. Next is `AWS_BEARER_TOKEN_BEDROCK`, which holds a bearer token (an Amazon Bedrock API key that replaces request signing). Last is the client's AWS credential chain, which includes `AWS_ACCESS_KEY_ID`, `AWS_SECRET_ACCESS_KEY` and `AWS_SESSION_TOKEN`.
- [ ] **No leftover token is in the environment.** The code above passes no credentials, so a bearer token left from early testing would take priority over AWS keys in the same environment. Unset `AWS_BEARER_TOKEN_BEDROCK` if the service should sign with AWS credentials.
- [ ] **A short-term token matches the region.** If the service does use one, it works only in the AWS region where it was generated.
- [ ] **The reply is selected by type.** The `find` call looks for the first block whose `type` is `"text"`, and the `if` guards the case where none is found.